**Q: I'm new to this. I've found the GitLab plugin for Claude Code in the marketplace, but what do I actually type once I have it?**

You write ordinary requests in natural language. Two steps come first: the GitLab plugin has to be installed, and it has to be authenticated with your GitLab account. After that, you can ask Claude Code about your GitLab projects in plain sentences. The plugin's marketplace listing suggests four prompts to try:

- "show me open merge requests in my project"
- "what's the status of the latest pipeline"
- "create an issue for the authentication bug"
- "list recent commits on the main branch"

Three of these ask for information about a project, and the prompt about the authentication bug asks for a new issue to be created.